**`GET /rest/api/contentbody/convert/async/{id}` (Confluence Cloud v1)**

This endpoint polls an asynchronous Confluence body-format conversion. Its `status` field takes one of five values, and the converted body appears in `value` when the status is `COMPLETED`. Results are cached for about 5 minutes. The API reference in the confluence plugin of Anthropic's claude-tag-plugins repository advises bounding the poll loop and stopping on `FAILED`, at which point the `error` field gives the reason.

```
GET /rest/api/contentbody/convert/async/{id}
status: WORKING / QUEUED / RERUNNING / COMPLETED / FAILED
```